**The Sonnet vote budget in math-olympiad**

For the Sonnet tier, the math-olympiad skill's vote budget is 5 verifiers, each of which confirms or refutes a candidate proof. The thresholds are 4 confirms or 2 refutes. The skill's file `model_tier_defaults.md` gives the rationale in two short sentences: "4-of-5 tolerates one flake. 2 dissents is signal." A flake here is a single unreliable vote. math-olympiad is a Claude Code plugin for competition math with adversarial verification, kept in the anthropics/claude-plugins-official repository.